**Q: What sequence is Claude told to follow when I run the matter-workspace command? Will it edit files without asking me?**

The instructions call for confirmation before writing. The matter-workspace skill in the ip-legal plugin of Anthropic's claude-for-legal repository tells Claude first to read the practice-level profile at `~/.claude/plugins/config/claude-for-legal/ip-legal/CLAUDE.md`. Claude is then to dispatch on the first token of `$ARGUMENTS`, meaning the first word typed after the command, which is one of `new`, `list`, `switch`, `close` or `none`. The final instruction reads: "Show the user what changed and confirm before writing."